Marketing at a bike-rental network wants to announce that riders can create an account with their Claude identity while adding the network's connector. The code passes on the test server, yet nobody adding the connector from its listing is offered that choice.

Nothing is broken. In sign-up from a connector, a dialog box offers **Continue with Claude** when someone adds the connector from the Connectors Directory or a chat suggestion. That dialog box stays off for a listing until the developer tests it with the listing and asks Anthropic to turn it on. A passing run on a test server doesn't switch it on.

The announcement should wait for those two steps. Signing in with Claude is a beta service, so endpoints, parameters, and behavior can change, and it might not be suitable for production use.